A small team sells a project-tracking tool and offers a connector for it in Claude. Their funnel shows people quitting at the registration form, and the team wants newcomers from Claude to get an account with less effort.

Sign in with Claude, in beta on Claude Platform, addresses this in three ways. It brings in new users, because people sign up from inside Claude when they add a connector that has a Verified listing. It reduces drop-off at sign-up, since newcomers use their Claude account and have no separate login to create. It also gives each person one login everywhere: the same account works from the team's connector and from their app or website.

The first benefit depends on the listing, so the team's connector needs a Verified one.